When a Claude Enterprise organization uploads a new Plugin version through the Plugins API and members keep receiving the old one, a pinned served version can be the cause. In that state, API uploads are kept in storage without being served, although a version that comes from claude.ai might still alter what members get. There is currently no way to reverse the state, whether in claude.ai or by an API call. The pin is set by the Update Plugin endpoint, `POST /v1/organizations/plugins/{plugin_id}`.